Mikael Thuneberg, founder and co-CEO of the marketing data company Supermetrics, described the problem that its Claude connector addresses in one line: "Dashboards are fixed: they answer the questions their designer anticipated, and nothing else." Supermetrics customers already had plenty of dashboards. When a question fell outside what a dashboard anticipated, a marketer had to wait on a technical colleague or export and reconcile the data by hand.